**Why the fallback list is missing from a Models API response**

A Models API call that sends a `fallback-credit` beta and nothing else comes back without the model's permitted fallback models. The fix is to send a `server-side-fallback` beta on the request. The response then includes the list on the Claude API, on Claude Platform on AWS and on Claude Models on Google Cloud (Anthropic managed), in the `beta/models` field `beta_model_info.allowed_fallback_models`.